Before writing any application code, Fatima wants to try changing a Claude Tag setup's add-ons straight from her terminal, with her API key and the target identifier in environment variables.

A single curl call to Update Bundle Plugins, a beta organization endpoint of the Claude API, sets the Plugins a Bundle holds:

```bash
curl https://api.anthropic.com/v1/organizations/claude_tag/bundles/$BUNDLE_ID/plugins \
    -H 'Content-Type: application/json' \
    -H 'anthropic-version: 2026-10-21' \
    -H 'anthropic-beta: experimental-claude-tag-2026-10-21' \
    -H "Authorization: Bearer $ANTHROPIC_API_KEY" \
    -d '{
          "plugin_ids": [
            "plugin_01JyHfbRkZvD1gW7oTqXc3Ne"
          ]
        }'
```

`$BUNDLE_ID` holds the Bundle's identifier, which starts with `capp_`, and `$ANTHROPIC_API_KEY` is passed as a bearer token. She swaps in a `plugin_` identifier available to her organization. Run as written, the call leaves the Bundle with that one Plugin, because `plugin_ids` replaces the entire list, so she includes any existing entries she wants to keep.